**Constraining what users enter for a Claude Code plugin setting**

To block blank input in a plugin's configuration dialog, set `required` to `true`. A fallback string, number, boolean or string array goes in `default`. Numbers are bounded with `min` and `max`, and a `string` becomes a list with `multiple`. For a fixed set of choices displayed as a `/config` picker, a `string` takes `options`, which needs Claude Code v2.1.271 or later and doesn't combine with `multiple` or `sensitive`. All of these are optional fields of a `userConfig` entry.

```json
{
  "userConfig": {
    "tone": {
      "type": "string",
      "title": "Tone",
      "description": "Voice for generated replies",
      "options": ["neutral", "warm", "formal"],
      "default": "neutral"
    }
  }
}
```